**Sending text as a content block**

To pass text to Claude as a typed block in a Messages API request, build an object whose `type` is `"text"` and whose `text` holds the words. An empty string doesn't meet the schema, since at least 1 character is required. If needed, the same object can carry `cache_control` or `citations`, both optional:

```json
{"type": "text", "text": "Can you explain LLMs in plain English?", "cache_control": {"type": "ephemeral"}}
```

The Claude API calls this object `TextBlockParam`.